**Q: First step of TRES onboarding: is it only for on-chain wallets? We also have exchange accounts to bring in.**

Exchange accounts are covered too. Step 1 of the tres-onboarding skill in the TRES Finance plugin is Upload Wallets, and it invokes the tres-wallets-upload skill. That skill guides you through adding on-chain wallets and/or exchange accounts into TRES, so you can bring either kind or both. Once the wallets are created, the onboarding skill has Claude confirm the count and proceed. The scripted transition to the next step is: "Wallets are uploaded. Next, we'll collect on-chain data for them."